Kenji, an engineering lead, keeps a calendar reminder for Friday afternoons that says "ask Claude for the migration status." Some weeks he forgets, and when he remembers, he has to point Claude Cowork at the right materials again.

A scheduled task inside a Cowork project replaces the reminder. A project is a workspace tied to one stream of work, and scheduled tasks are recurring runs that belong to it, such as a Friday status pull, a pre-meeting brief or an end-of-month rollup. Kenji sets one up from a conversation inside the migration project, asking there for the status pull to recur on Fridays. The task then runs with the project's context every time, so he doesn't have to supply the materials again each week. His global instructions, the standing brief in Settings, are also referenced in every scheduled task.